The baseline in a Claude API preserved-thinking audit consists of three measurements: the share of conversations with a break, the distribution of the first-break turn, and replayed-thinking coverage, meaning how much of the test slice of captured conversations actually sent thinking back. A break is a history edit that invalidates later thinking blocks on models like Claude Fable 5.1. The causes uncovered are then ranked by the turns of reasoning each one loses.